**A flat metric shows as yellow, not green, in the color scheme from Anthropic's metrics-review skill. Correct?**

Correct. The metrics-review skill in Anthropic's product-management plugin recommends color status indicators on product dashboards so that health can be read at a glance, and it assigns flat metrics to yellow. The three colors work like this:

- Green marks a metric that is on track or improving.
- Yellow marks one that needs attention or is flat.
- Red marks one that is off track or declining.

Each color therefore pairs a status with a direction of movement, which fits the skill's advice that a dashboard should always show a comparison and trend direction beside the current value.